**How do I unlock Bypass permissions in Claude Desktop? Can't seem to pick it.**

It depends on your plan. With Pro, Max, or Ultra, open **Settings > Code** or **Settings > Claude Code** and enable "Allow bypass permissions mode". On Team and Enterprise plans, the mode is controlled by organization policy.

Before enabling it, know what it does: Bypass permissions is the Code tab permission mode in which Claude skips most permission prompts, the same as `--dangerously-skip-permissions`. It should be used only inside sandboxed containers or VMs. If you're in a cloud session, Bypass permissions isn't available there at all.